Before choosing a model for a houseplant-care app, a developer wants to loop one OpenAI-style test script over many Claude models and needs to know which names will work.

The OpenAI SDK compatibility layer, which lets an official OpenAI SDK call the Claude API, supports these model names:

- Fable: `claude-fable-5-2`, `claude-fable-5-1`, `claude-fable-5`
- Mythos: `claude-mythos-5-2`, `claude-mythos-5-1`, `claude-mythos-5`, `claude-mythos-preview`
- Opus: `claude-opus-5-6`, `claude-opus-5-5`, `claude-opus-5`, `claude-opus-4-8`, `claude-opus-4-7`, `claude-opus-4-6`, `claude-opus-4-5-20251101`
- Sonnet: `claude-sonnet-5-6`, `claude-sonnet-5-5`, `claude-sonnet-5`, `claude-sonnet-4-6`
- Haiku: `claude-haiku-5-5`, `claude-haiku-4-5-20251001`

The script passes each name as `model` on a client whose base URL is `https://api.anthropic.com/v1/` and whose key is a Developer API key from the Claude Console. Two entries on the list carry a date suffix, `claude-opus-4-5-20251101` and `claude-haiku-4-5-20251001`. The layer is a stable feature on the Claude API, intended primarily for this kind of testing and comparison.